**Finding out what an MCP server supports**

Before making other calls, a Model Context Protocol (MCP) client can ask a server which protocol versions it supports and which capabilities (features such as tools, resources or prompts) it offers. In version `2026-07-28`, servers are required to implement this request, while clients may choose to send it ahead of anything else. The response lists versions in a field such as this one:

```json
"supportedVersions": ["2026-07-28"]
```

The method that the client calls for this is `server/discover`.